**Anthropic's training commitment for retained data**

Anthropic's commitment on model training covers the data that a Claude API feature has to store in order to work. Such retained data is never used to train models unless the customer has given express permission. It is one of several commitments Anthropic makes for features that necessarily require storage, alongside keeping only what is technically necessary.